The `await foreach` loop over `stream.Enumerate()` is the basic way to read session events for Claude Managed Agents (beta) in the C# SDK. It awaits each handler in turn, so it answers one tool call at a time. Here `stream` is the open event stream, `Approve` is your own approval function, and `Confirm` sends the allow or deny decision:

```csharp
await foreach (var e in stream.Enumerate())
{
    string? permission = e.EvaluatedPermission?.Raw();
    switch (e.Value)
    {
        case BetaManagedAgentsAgentToolUseEvent call when permission == "ask":
            await Confirm(call.ID, Approve(call.Name, call.Input));
            break;
    }
}
```

No further event is read until that line completes. Slow tools and approvals belong in their own tasks, which leaves the loop free to keep reading.